**Comparing the four `chat` scopes in Zoom's classic OAuth model**

The classic scope reference in the Zoom plugin (part of Anthropic's knowledge-work-plugins repository) lists four Zoom OAuth scopes in the `chat` family. A scope is a permission that an app requests, and each one has a list of associated APIs. The two read scopes share the description "View Chat Message Info", and the two write scopes share "Manage Chat Message Info", so the descriptions alone do not separate them. In both pairs, the `:admin` scope has the shorter list.

| API or task | `chat:read` | `chat:read:admin` | `chat:write` | `chat:write:admin` |
|---|---|---|---|---|
| Get a shared space; list spaces, their members and channels | Yes | Yes | Yes | Yes |
| List custom emojis | Yes | Yes | Yes | Yes |
| List pinned history messages of channel | Yes | Yes | Yes | No |
| Get file info | Yes | No | No | No |
| Create, delete or update settings of a shared space | No | No | Yes | Yes |
| Add or remove members; promote or demote administrators | No | No | Yes | Yes |
| Transfer shared space ownership | No | No | Yes | Yes |
| Add or delete a custom emoji | No | No | Yes | Yes |
| Move shared space channels | No | No | Yes | No |
| Delete a chat file | No | No | Yes | No |
| Perform operations on the message of channel | No | No | Yes | No |

The read scopes differ by a single entry, because Get file info appears under `chat:read` and not under `chat:read:admin`. The write scopes differ by four entries. Delete a chat file, Move shared space channels, List pinned history messages of channel and Perform operations on the message of channel are listed for `chat:write` but are absent from `chat:write:admin`.